**Q: I'm new to this. One of Brex's tips for Claude Code is "Start with Discovery." What's the thinking behind that?**

"Start with Discovery" is one of the best practices that became standard at Brex as teams adopted Claude Code, Anthropic's agentic coding solution, according to Anthropic's October 2025 article. It rests on an observation from Sumeet Marwaha, Brex's Head of Data & Analytics, about where knowledge lives. "Being able to find what you need is not really stored in some staff engineer's brain anymore," he said. "It's in the codebase, accessible to everyone." In his view, locating information no longer depends on what one senior engineer remembers.